Merging figures from Daloopa and S&P Global into one coherent investment memo takes careful synthesis, and Claude offers two optional ways to strengthen it and improve the finished document. The first is to open the model menu and raise the effort level. The second is to switch on thinking, which applies only to models that offer a thinking toggle. Connecting those platforms relies on Claude Enterprise capabilities and may call for provider subscriptions or licenses.